**6 auth and 9 meeting virtual methods**

An abstract class error in a C++ project using the Zoom Meeting SDK for Windows points to virtual methods that were left unimplemented. The required set is listed as 6 auth methods plus 9 meeting methods in `references/interface-methods.md`. Build errors mentioning `uint32_t` or `AudioType` have a different cause, namely dependencies between SDK headers. Both diagnoses, along with the interface methods reference, belong to the zoom-meeting-sdk-windows skill in the Zoom plugin of Anthropic's knowledge-work-plugins repository.